**Reading `/rooms:book_team_meeting (MCP)`**

`/rooms:book_team_meeting (MCP)` is an example of how Claude Code displays an MCP prompt, a saved message from an MCP server, in the command list that opens with `/`. The part before the colon, `rooms`, is the name that the server was given when it was connected to Claude Code. The part after the colon, `book_team_meeting`, is the name of the prompt itself.